An investment committee member distrusts polished forecasts and asks which statements in a trial report will actually be put up for checking. In Clinical Trial Forecast, a skill in Anthropic's anthropics/life-sciences repository, the claim-extraction prompt sets the scope. It tells Claude to pull from the probability-of-technical-success forecast the headline claims "that a skeptical reader would want checked."

Five groups qualify:

- every bottom-line, summary or thesis bullet;
- every issue heading that asserts a fact;
- every quantitative fact that carries a recommendation or an estimate;
- every stated simulation parameter value together with its justification, if the report has a model;
- every recommendation.

A heading counts when it asserts a fact, and a number counts when a recommendation or estimate rests on it.